The FAQ for CIOs and IT leaders in Anthropic's Claude for legal adoption roadmap applies to two products. One is Claude.ai, meaning web and desktop chat, and the other is Claude Cowork, a desktop application. The questions are ones that legal teams might need to address for their CIOs. Custom applications built on the Claude Platform come with additional configuration options, and those are handled directly with the account team.